**One helper script for several environments or tenants**

Users of Claude Desktop on 3P may differ by environment or tenant while sharing the same installed credential helper (the executable that prints their inference token). By default the app runs it with no arguments, so the difference has to be configured. To get the command `/opt/corp/bin/corp-cred-helper --environment production`, use:

```json
{
  "inferenceCredentialHelper": "/opt/corp/bin/corp-cred-helper",
  "inferenceCredentialHelperArgs": ["--environment", "production"]
}
```

The array of strings, each delivered unchanged and in sequence as its own argument, is the `inferenceCredentialHelperArgs` key.